The return value of `batch_moderate_messages(messages, unsafe_categories)`, Anthropic's Python example function for batch content moderation on the Claude API, is the whole parsed assessment object. To produce it, the function looks through `response.content` for the first content block whose `type` is `"text"`, then parses that block's `text` with `json.loads`. Here `response` is the result of `client.messages.create`.

```python
text_block = next(block for block in response.content if block.type == "text")
assessment = json.loads(text_block.text)
return assessment
```